Omar has to type a number into the monthly cap for his law firm's paralegal group in Claude Enterprise, and his instinct is to pick a round figure and copy it to every group.

The amount of a spend limit is a trade-off. A lower limit keeps spend close to plan, but it can pause members partway through work they rely on Claude for. A higher limit keeps work moving, but it lets spend build before Omar has looked at what it is going toward. He should also expect that usage can go slightly over a limit before it pauses, so the final figure may land a little above the number he enters. Instead of one guess for everyone, he chooses each group's amount from the organization's usage and spend data, such as month-to-date spend and time at limit on the Usage page.